Turning on fast mode for Claude Fable 5.2 depends on the cloud platform. Claude Models on Google Cloud (Anthropic managed) takes the `speed: "fast"` setting, and so does Claude Models on Google Cloud (Google managed), where pricing is Google Cloud's own. Claude in Microsoft Foundry offers fast mode for deployments hosted on Anthropic, but selects it by model ID instead of by parameter. There, omit `speed` and direct the request to a deployment of `claude-fable-5-2-fast`.